A bootcamp mentor watches a learner run five notebook cells in a row and then ask what any of them did. The cells work, but no text sits between them. The cookbook-audit style guide in the anthropics/claude-cookbooks repository sets an expectation for the prose on both sides of code: "Code blocks should explain what they're about to do before they are introduced, and what we just learned after they are run." The rule belongs to the guide's advice on core cookbook sections, which also lists code without context among the things to avoid. To apply it, the mentor edits each of the five cells in the same way. Above the block he writes what it is about to do. Below the block he writes what was just learned from running it.